**`session_state_changed` events are opt-in**

`session_state_changed` events became opt-in in version 0.2.83 of the Claude Agent SDK for TypeScript. After that change, an application received them only when an environment variable was set:

```
CLAUDE_CODE_EMIT_SESSION_STATE_EVENTS=1
```

Code that listens for these events on version 0.2.83 without setting the variable does not get them, because the change made delivery depend on it.